**Getting an editable server list in the MCP Inspector**

To be able to edit the server list in the MCP Inspector web client, launch it with a catalog file behind it. Running `mcp-inspector --web` uses the default one at `~/.mcp-inspector/mcp.json`, seeded the first time you launch. Passing `--catalog <path>` points at a file of your choice, which gets the sample servers when it doesn't exist yet. The list appears on the Servers screen, the client's entry point, where a row shows transport and connection state and offers a control for opening that server's settings.